**Claude Opus 5.6 gave me a timeline for a refactor that looks far too short for our two developers. Is it just bad at estimating?**

It may have been estimating for itself. Time estimates from Claude Opus 5.6 usually assume that the model does the work. When people will do it, say so in the prompt:

```text
How long will this refactor take? Two developers on our team will do the work.
```

Beyond that, no prompt changes are needed. You can ask Claude Opus 5.6 how long its own work will take, whether for a single task or a whole roadmap. Treat the answers as rough figures.